**Decision guide: which Engineering plugin prompt fits the job?**

The Claude plugin marketplace lists a plugin called Engineering (claude.com/marketplace/plugins/engineering). It is meant to streamline five kinds of engineering work: standups, code review, architecture decisions, incident response, and technical documentation. This guide matches three common situations to the example prompts that the listing gives.

**Is a code change waiting for someone to check it?** That is code review. A pull request, or PR, is a proposed change submitted for examination, and the listing's sample wording is "Review this pull request and flag potential issues with error handling and performance". The prompt directs attention to two concerns, error handling and performance.

**Did something break, and does the team need a written account?** That falls under incident response. A post-mortem is a report written after a failure, and root cause analysis is the search for the underlying reason it happened. The listing's example combines them: "Write a post-mortem for yesterday's database outage with root cause analysis".

**Does the team need a short report on recent work?** That calls for a standup summary. A standup is a brief team status meeting, and commits are saved changes to a codebase. The example in the listing reads "Summarize our team's recent commits and PRs into a standup update".

Pull requests appear in two of these prompts, in different roles. The code review prompt examines one pull request for potential issues, while the standup prompt gathers the team's recent PRs and commits into an update.